After an upgrade to the `anthropic` Python SDK 1.x, a genealogy site's interactive lookups started raising `TypeError` over `temperature`, while its weekly bulk job that summarizes family letters raised nothing. The developer concluded that the setting was being silently dropped from the bulk requests.

It is still being sent. For `messages.batches.create()`, 1.x removed `temperature`, `top_p` and `top_k` from the TypedDict (the typed dictionary definition) describing each request's `params`. A type checker such as `pyright` or `mypy` therefore flags the key, but at runtime the SDK forwards it.

The API and the model then decide the outcome. Claude Opus 4.7 and later return a 400 for any request carrying one, and API version `2026-10-21` rejects them on every model. Remove the key unless the job sends `2023-06-01`, pins an accepting model like Claude Sonnet 4.6, and depends on the value.